`Anthropic` is the package name of the Anthropic C# SDK for the Claude API, and `dotnet add package Anthropic` adds it to a project. The quickstart first generates a console project called `ClaudeQuickstart`, installs the package there, and later starts the program with `dotnet run`.

```bash
dotnet new console -n ClaudeQuickstart
cd ClaudeQuickstart
dotnet add package Anthropic
```

Two `using` directives at the top of `Program.cs` bring the SDK into the code:

```csharp
using Anthropic;
using Anthropic.Models.Messages;
```